**Q: I'm new to this. When one AI agent checks another agent's work, how does the back-and-forth actually go, and when does it stop?**

Anthropic's April 2026 article on multi-agent coordination patterns calls this arrangement generator-verifier. One agent, the generator, receives a task and produces an initial output. It passes that output to a second agent, the verifier, which checks whether it meets the required criteria. The verifier has two options: accept the output as complete, or reject it with feedback. After a rejection, the feedback is routed back to the generator, which uses it to produce a revised attempt. The loop ends in one of two ways: the verifier accepts the output, or the maximum number of iterations is reached.